**Q: It's only me and two teammates running this MCP server on our own laptops. Local stdio is fine for that, right?**

Yes. Anthropic's `build-mcp-server` skill, in the mcp-server-dev plugin, says local stdio is acceptable when the users are just the developer or their team on their own machines, and calls it the easiest to prototype.

The advice changes with the audience. If anyone who installs the Model Context Protocol (MCP) server will use it, remote HTTP is strongly preferred, with MCPB (a local server packaged with its runtime) as the choice if it must be local. For Claude desktop users who want UI widgets, the skill suggests an MCP app, which can be either remote or MCPB.